Hiding or shortening the reasoning text that a Claude API response displays takes nothing away from what the API can restore afterward. One value on each thinking block (a block of Claude's reasoning) stays the same for every `display` value, and from it the API confirms that Claude wrote the block and recovers the reasoning on subsequent requests. An application handles that value as an opaque string, making no attempt to decode it and no assumption about how long it is. The field is `signature`.